OAuth metadata, token and registration endpoints are the exception to the rule for ports exposed by a Claude Enterprise MCP tunnel: they can stay open on a route's port. A route, along which the proxy forwards requests, exposes each path on its internal host and port, so each path should require authentication. Any other endpoint that must work without authentication, such as health, metrics, or an MCP server with no sign-in, belongs on a port that has no route.